Two days after upgrading, the maintainer of a ticket-sorting service for a bike-share company tries to go back to the previous release of self-hosted Claude Managed Agents. It won't start on the database. In between, an agent had launched one background script, which failed.

That failed attempt was a workflow run, part of the beta feature called dynamic workflows, where an agent writes a script that starts many agents. After the first run, even a failed one, releases that predate dynamic workflows can't start on that database. Rolling back to such a release means restoring a backup from before the run and losing the changes made since.

Because the feature is on by default, an operator who wants to keep the rollback path open prevents a first run by turning dynamic workflows off.